**MCP Inspector CLI client (`--cli`)**

The CLI client is the scriptable, machine-readable mode of the MCP Inspector, the reference tool for testing and debugging Model Context Protocol (MCP) servers. It starts with `npx @modelcontextprotocol/inspector --cli` and is meant for CI, shell pipelines and coding agents. The command below launches a local server, lists that server's tools with the `tools/list` method, and exits.

```bash
npx @modelcontextprotocol/inspector --cli node path/to/server/index.js --method tools/list
```